Automatic key refresh has just been switched on in the cloud account of a veterinary appointment-reminder service. Its developer opens the Claude Console looking for somewhere to paste the new version, finds nothing to fill in, and considers booking a maintenance window.

Neither step is needed. The service uses customer-managed encryption keys (CMEK), so the key lives in the company's key management service (KMS) while Claude stores a record pointing to it. Rotating the key material within the same key is done in the KMS, on whatever schedule the customer picks, and requires no action in Claude. Rotation also leaves nothing to undo.

One setting deserves a check in the KMS: earlier key versions should remain enabled after each rotation. Moving to a different key isn't rotation, and a workspace or organization can't make that switch.